On Sunday nights, Devon opens four things side by side: the class list, the gradebook, the attendance sheet and a document of remarks about individual fourth graders. He cross-checks them by hand and writes three versions of Monday's math activity. It takes most of the evening.

Claude for Teachers can plan from those same records. It accepts the class data a teacher already keeps, such as the roster, scores, attendance and the teacher's own notes. Devon gives it those four items, and Claude for Teachers uses them to plan differentiated lessons, which are lessons adjusted for each group of students. His remarks about individual children count as input alongside the numbers. As a verified US K-12 educator, Devon can use the product free.